The default workspace is the one place in an Anthropic organization where a non-human identity needs no added membership. For every other workspace, someone has to add it as a member before it can act there. A federated token from Workload Identity Federation is subject to this condition, and so is a service account key scoped to the organization. The identity in question is the service account (`svac_...`), and each one in the organization is a member of the default workspace.